Adding `inference_geo` to a `POST /v1/messages` call tells the Claude Messages API where to run model inference for that particular request. The parameter is part of Claude Platform's data residency feature and is supported on Claude 4.6 and later models; earlier models answer it with a 400 error. Setting it on every call is optional, since a workspace can carry a default geo that applies whenever a request leaves the parameter out. On Claude Models on Google Cloud (Anthropic managed), that workspace default is fixed at `"global"`.